One repository at a bike-share operator holds a Python rider-help bot, a demand-forecasting notebook and some CSS. A new hire asks why Claude Code brings in Claude API reference material for the bot but not for the rest.

That material comes from the bundled `claude-api` Agent Skill, which activates automatically in three cases:

- The code imports an Anthropic SDK: `anthropic` for Python, `@anthropic-ai/sdk` for TypeScript/JavaScript.
- The developer asks Claude to build, debug or optimize something with the Claude API, an Anthropic SDK or Managed Agents (beta).
- A model reference or a Claude feature (prompt caching, adaptive thinking, compaction, tool use, batch, files, citations, memory) is added, modified or tuned in a file.

The bot imports `anthropic`, so it qualifies. The skill does not activate for general programming such as the CSS, ML/data-science work such as the notebook, or code importing other AI SDKs such as OpenAI.